When a tool written with the Anthropic TypeScript SDK can't do its job, the model needs to hear why. The way to tell it is to throw `ToolError` from `run`, the function that holds the tool's logic. In this beta `betaZodTool` example, `isValidUrl` is the developer's own function:

```typescript
import { betaZodTool } from "@anthropic-ai/sdk/helpers/beta/zod";
import { ToolError } from "@anthropic-ai/sdk/resources/beta/messages";
import { z } from "zod";

const checkTool = betaZodTool({
  name: "check_url",
  inputSchema: z.object({ url: z.string() }),
  description: "Check that a URL is valid",
  run: async (input) => {
    if (!isValidUrl(input.url)) {
      throw new ToolError(`Invalid URL: ${input.url}`);
    }
    return "The URL is valid";
  }
});
```